To find a public company's 10-K before extracting its financials into a model, the SEC EDGAR browse address below is filled in at the `[TICKER]` placeholder:

```
https://www.sec.gov/cgi-bin/browse-edgar?action=getcompany&CIK=[TICKER]&type=10-K
```

Switching the final parameter to `type=10-Q` is the route to quarterly data. Both instructions form Step 1, "Locate the Filing", of the SEC Filings Data Extraction Reference, a file in the 3-statement-model skill of the model-builder plugin in Anthropic's anthropics/financial-services repository.